**Troubleshooting: a Claude API request ends before any answer appears**

**Symptom.** After `max_tokens` was lowered to make replies shorter, some requests return `stop_reason: "max_tokens"` with little or no answer text. Thinking, the reasoning a model writes before and between answers and tool calls, is on.

**Cause.** `max_tokens` is a hard cap on the tokens the model can emit on a given turn. The model is never shown this number, so reducing it doesn't necessarily lead to a shorter reply. Whenever thinking is on, the cap also counts thinking and tool calls along with text. A low value can be used up before the answer has started.

**Fix.**
1. Raise `max_tokens` until real answers no longer reach it.
2. Catch `stop_reason: "max_tokens"` the way you would catch an error, so a cut-off turn is not passed along as a finished one.

**If the aim was to limit tokens over a whole agent loop.** The Claude API's limit for that is a task budget. It is a single allowance of tokens that every request in the loop draws on, and it counts thinking, tool calls, tool results and text. Unlike `max_tokens`, the budget is visible to the model, which paces its work to what remains.

**Related symptom: the agent quits early or skips steps.** A task budget is not deterministically enforced, and one that is too tight can cause exactly this behavior. Check whether the allowance is large enough for the work before looking for other causes.